**Surely two running results for one call always get combined? My indexing job reports twice before Claude gives a usable response.**

Not always. When a response has been left out of `messages` in a Claude API async tools conversation, check what the last `user` message holds for the call.

If it's the first running result, the initial `status: "running"` block, leave it unchanged and don't send the new output yet.

If it's a progress update, a later result with interim output, replace it with one block that has both outputs and the new result's `status`. Otherwise the update's output is lost:

```json
{
  "type": "tool_result",
  "tool_use_id": "toolu_03",
  "status": "running",
  "content": "Index job 4: 300 files done so far.\nIndex job 4: 700 files done so far."
}
```